**Q: Quick review, please: my egress allowlist for the MCP tunnel Helm chart has TCP 443 and TCP 7844. Complete?**

You're missing UDP on 7844. A Kubernetes cluster running Anthropic's MCP tunnel chart needs outbound connectivity to two destinations:

| Destination | Port | Protocol |
| --- | --- | --- |
| `api.anthropic.com` | 443 | TCP |
| Tunnel edge | 7844 | TCP and UDP |

Your 443 entry is right as long as it reaches `api.anthropic.com`. For the tunnel edge, allow both protocols on port 7844. Separately, the MCP servers you list under `gateway.config.routes` have to be reachable from the cluster. MCP tunnels on Claude Platform are in research preview, with access granted by request.